**When contextual retrieval is most valuable**

Contextual retrieval, where Claude adds a short situating snippet to each chunk before indexing in a RAG (retrieval-augmented generation) pipeline, pays off most in four situations. The first is documents with complex internal relationships between sections. The second is chunks that refer to concepts defined elsewhere in the document. The third is when accurate retrieval depends on understanding the document's structure. The fourth is work with technical documents, reports or academic papers.